When isolation is left to individual users, whether a local server runs contained or as a bare process depends on who installed it. Administrators can remove that dependence by deciding once how servers run on the machines they manage and documenting the decision. For local Model Context Protocol (MCP) servers, this decision is called the default runtime posture. It can be a single sentence, such as a rule that puts third-party servers in containers and mounts no home directory into them.